Every time her automated guard rejects a command, Lucía's Claude Code session halts with a warning line, and she has to type a new message to get moving. As an infrastructure engineer running long refactors, she wants Claude to learn why the command was refused and try another route.

Her guard is a prompt hook (`type: "prompt"`) on `PreToolUse`, the event that fires before a tool call. On `ok: false` the call is denied, and by default the turn ends with the deny reason shown in the chat as a warning line. Setting `continueOnBlock: true` returns the reason to Claude as the tool error so it can adjust and continue, which is equivalent to a command hook's `permissionDecision: "deny"`.

```json
{
  "hooks": {
    "PreToolUse": [
      {
        "hooks": [
          {
            "type": "prompt",
            "prompt": "Block any force push. $ARGUMENTS",
            "continueOnBlock": true
          }
        ]
      }
    ]
  }
}
```